A job that needs a very long reply from a Haiku model points toward Claude Haiku 5.5, since Claude Haiku 4.5 is absent from the models that can produce up to 300k output tokens in batches. The same allowance covers five Opus models (Claude Opus 5.5, 5, 4.8, 4.7 and 4.6) and three Sonnet models (Claude Sonnet 5.5, 5 and 4.6). It is a beta capability of the Message Batches API, and the header that enables it is `output-300k-2026-03-24`.